`user_profile.program_status_updated` in the API and **Program status updated** in the Claude Console are two names for one subscription: the event that a customer's Enterprise Frontier Safeguards (EFS) status might have changed. A platform subscribes an organization webhook endpoint by choosing the Console option or by listing the event in `enabled_events` (Java, PHP: `enabledEvents`; C#, Go: `EnabledEvents`):

```json
{"enabled_events": ["user_profile.program_status_updated"]}
```

Organization webhooks exist only on Claude Platform. An organization approved to offer EFS usually doesn't need to request access to them.